**I kept Edit out of my Claude Code subagent's `tools`, then turned on `memory`. Now it can edit project files. I figured memory access was confined to the memory folder?**

It isn't confined. Once memory is enabled for a subagent, Claude Code gives it the Read, Write and Edit tools, and all three operate outside the memory directory as well as inside it. That explains the edits to your project files.

To take one of the three away, name it in the subagent's `disallowedTools` field. This example keeps memory on and removes Edit:

```yaml
---
name: code-reviewer
description: Reviews code for quality and best practices
memory: project
disallowedTools: Edit
---
```